**Revoke and Remove allow**

**Revoke** undoes an earlier decision to allow a skill or plugin version past Claude Enterprise's security scan. It sits on the same skill or plugin page in **Organization settings** where the version was allowed. Select **Revoke**, then **Remove allow**. The scan's result applies once more, so a version the scan had blocked becomes blocked again. Revoking doesn't bring back an earlier version of the skill or plugin.